Anthropic's guide "Building an AI-native revenue organization" lays out a rollout plan for bringing Claude to a sales organization in three phases: set up, pilot and scale. Alongside the phases, the plan presents the use cases that revenue teams run most, mapped by role. The guide was published on September 15, 2026, and is aimed at revenue leaders.